A buyer at a fabrication shop has released a request for quotation on a set of brackets. She now faces writing to five suppliers, reminding the slow ones, and sorting out whatever comes back. She wants to know how much of that work an assistant can carry.

In the Claude for Manufacturing plugin, found in the anthropics/claude-plugins-official repository, the `supplier-quote-request` skill runs this supplier loop once the package has been released. The loop consists of one email per supplier, chases, restatement requests, a comparison of the bids and a recommendation.

The plugin's shared `approval-gates.md` file, which says what a user's yes covers, names two edges that matter in this loop. The send gate keeps every supplier email as a draft that the buyer sends herself. The selection record is made only when she chooses the supplier, because the skill only recommends.